Anthropic's webinar "How the Claude Code team does code review," set for November 18, 2026, was announced as teaching how to tune AI code review with two files, CLAUDE.md and REVIEW.md. The tuning has two stated aims. Findings, meaning the issues the AI reviewer reports, should stay accurate, and the rounds of review on a change should converge.